**I log `amr` from Claude sign-in ID tokens and see `fed` a lot. Does that mean enterprise SSO?**

Not necessarily. For signing in with Claude, a Beta Service, `amr` says how the person signed in to Claude, and `fed` covers four methods: Google, Apple, Microsoft, or single sign-on. The other value, `otp`, means an emailed sign-in link, a sign-in code, or an organization invite link.

The claim is an array with one value, so read that single element rather than treating `amr` as a string. For any other way of signing in, the claim is absent. An ID token from a refresh has no `amr` either, so handle a missing claim in your code.